Step 1 of `modernize-transform`, in Anthropic's Code Modernization plugin, writes characterization tests first. Claude spawns the test-engineer subagent, which encodes every observable legacy behavior as a test with concrete input and expected output in `modernized/$system/$module/src/test/`. Each test names the `RULE-NNN` id(s) it pins, in its name or a one-line comment. These tests define "done". No legacy credential becomes a fixture: fake same-shape values are used, and anything live is read from environment variables. Claude shows the user the test file and gets a yes before going on.